**Names needed to turn on server-side summarization**

A developer who wants the Claude API to summarize a long agent conversation on the server, and carry on from that summary, needs two strings. The beta header is `compact-2026-01-12`, and the feature's identifier is `compact_20260112`. The feature they enable is compaction. These are the values listed as of March 20, 2026 in the Claude Cookbook's context engineering notebook, which compares compaction with tool-result clearing and the memory tool.